If the Idira Secure Workload Access (SWA) Agent restarts, the spiffe-helper sidecar that fetches identity tokens for the Claude API still needs a working mount to reach it. On Kubernetes, mounting the directory that holds the socket, and not the socket file, provides that. The directory is `/tmp/swa-agent/public`, it appears at the identical path within the sidecar, and the volume type to use is `hostPath`.